A beekeeping supply store's developer told Anthropic the new S3 bucket would be in `us-east-1`. A colleague is now about to create it from a laptop whose AWS profile defaults to some other region, and asks whether the difference matters.

It does. With customer-owned storage in Enterprise Frontier Safeguards (EFS, in beta), the Admin API registration records the bucket's location in `provider_config.region`. If the real bucket ends up anywhere other than that registered region, activating the bucket fails. Because a bucket can be registered before it's created, the two values are easy to let drift apart when different people handle each step.

The colleague should create the bucket in `us-east-1`, matching what was registered. Whichever region a team registers also has to be one of the AWS regions that Anthropic supports, so that check belongs before the registration request is sent.